`%LOCALAPPDATA%` determines which drive needs free space on a Windows device that runs Claude Desktop for Claude for Government. Cowork, the agentic workspace in Claude Desktop, keeps its workspace there, so administrators should plan for about 20 GB free on the drive that holds that folder. Each device should also have at least 8 GB of memory. With less memory than that, Cowork tasks can run slowly or fail.